**How much testing a skill's scripts need**

To catch bugs and confirm that output matches expectations, a script placed in a Claude skill's `scripts/` directory has to be executed for real. When a skill holds many scripts that resemble one another, running a representative sample is enough, which weighs confidence in the whole set against the time it takes to finish. Anthropic's skill-creator skill, in the `anthropics/financial-services` repository, sets this requirement in Step 4, the editing stage.